Enforcement of the preserved-thinking check on the Claude API has a default outcome: a request carrying an invalid edit to `system`, `tools` or earlier messages is rejected. The check ties thinking blocks to the conversation that produced them. A developer can opt in to having the failing thinking blocks dropped instead, and a beta header is needed for two things: the request field that opts in and the response's list of dropped blocks. Which models are checked, and what a failure does, both change with releases; Anthropic's Preserved thinking documentation has the current state.